**Probing preserved-thinking enforcement: setup and readings**

A preserved-thinking enforcement probe tests whether the Claude API returns an error for a stale `thinking` block. Send the model the code targets (for example Claude Sonnet 5.5) an edited history of its own, with a thinking block after the edit, the `thinking-binding-controls-2026-08-01` beta header and no `prefix_mismatch_behavior` field.

- A 400 that the unedited history doesn't get: the request got the error.
- `thinking_mismatch_allowed` entries: it got none.
- An empty array: nothing is proven.

The Message Batches API returns 200 either way.